A beekeeping-advice app needs two extra model names on its self-hosted Claude Managed Agents server. One is a familiar model's ID with `-hive` appended. The other, `apiary-llm`, resembles nothing that the server knows. The developer assumes that both entries follow the same rules.

They don't. Models are added under the file-only `models.settings` map, and the form of the ID matters. When an ID is a known model's ID followed by a hyphen and more text, `fast_supported` (whether the model accepts `speed: "fast"`) isn't required, and the `64000` default for `max_tokens` doesn't apply. That covers the `-hive` name.

Any other added model must state `fast_supported`, and its `max_tokens` defaults to `64000`:

```yaml
models:
  settings:
    apiary-llm:
      fast_supported: false
```

An explicit `max_tokens` can't exceed the model's output limit.